**Reusing a development terminal for a Compose upgrade**

A shell that has been used for other Claude API work may still hold a base URL, an API key or an auth token in its environment. Run the Docker Compose upgrade of self-hosted Claude Managed Agents from that shell, and Compose hands those values to the server, whose model calls then use them. One command in that terminal, issued before the Compose commands, prevents it: `unset ANTHROPIC_BASE_URL ANTHROPIC_API_KEY ANTHROPIC_AUTH_TOKEN`.